**Why do I have three Claude API user profiles for one customer? I thought a matching `reference_id` would return the existing one.**

`POST /v1/user_profiles` isn't idempotent, meaning that repeating the call doesn't give back the earlier result. Three calls produce three new user profiles, and that holds even when `reference_id`, your own ID for the end customer, matches a profile that already exists.

Create the profile once, store the ID that comes back on your customer record, and reuse that ID from then on. Service instances should read the stored ID and not each create a profile of their own. As for timing, the profile has to be created before the first request that carries its ID, and customer onboarding is a common place to do that.